**How to approach a legacy migration with Claude agents**

"Your COBOL systems work—they're just impossible to maintain." That is how Anthropic's financial services guide to building autonomous AI agents opens its treatment of code modernization and legacy system migration. The guide presents AI agents as a way to modernize gradually without risking critical operations. It describes three strands of work, set out here as tasks; the guide does not prescribe an order.

**Translate the logic along with the syntax.** The guide says translation from COBOL to a modern language goes beyond syntax conversion, preserving business logic while modernizing architecture. Have Claude agents translate the code while understanding its embedded functionality. The same agents manage version control and generate test suites.

**Move mainframe components to the cloud.** Use Claude agents together with the AWS Mainframe Modernization service. The guide lists three conversions:

- Datasets are mapped to Amazon S3.
- Legacy transaction systems are converted into containerized microservices.
- Batch jobs are transformed into workflows.

**Preserve what people and documents know.** Legacy systems carry decades of embedded expertise, and the guide gives two ways to capture it. Give Claude the existing documentation, code comments and runbooks, which it analyzes and synthesizes into knowledge bases. Then hold interactive sessions with experts; in the guide's description, these sessions generate technical documentation, architectural diagrams and training materials for knowledge transfer across technology generations.